The text editor tool is an Anthropic-defined tool that lets Claude view, create and edit text files through the Messages API. Its pricing works the same way as for other tools used with Claude. A request is billed at the standard input and output token prices of whichever Claude model handles it, and including the tool adds a number of extra input tokens on top of the base tokens. The cost of using the tool therefore depends on the chosen model's token rates.